**Which thing should be counted?**

A veterinary supplies shop has a Claude API agent that sometimes overruns, and the developer's first instinct is to clamp reply length everywhere. The records show short replies, though, and a great many repeated stock lookups.

A limit should match the problem it addresses:

- **Seconds** fit when a user is waiting: a task timeout in code, plus elapsed time shown to the model.
- **Calls** fit when loops are the risk: a cap on calls per task in code, plus a last-call message.
- **Tokens** fit when replies run long: `max_tokens` on each response, plus a task budget across the loop.

In each pair, the first is an enforced stop that the model can't see and the second is an unenforced signal that it can. Repeated lookups point to calls. The developer sets the cap above what healthy tasks need and checks the eval.